A head of internal tools is asked to estimate a guided interview app that adapts to each employee's role, reads from the ticket tracker and exports a file. His instinct says it is a multi-month project, and he looks for a comparison.

Jamf's Nick Benyo, a Software Engineer on its Enterprise AI and Automation team, gave Anthropic one. His team built a skill, a reusable workflow, in Claude Cowork that guides engineers through their self-evaluations. He described it as a conversational UI with branching logic, role-based filtering, Jira integration, progress tracking and structured file export. Asked how long it took to build, he answered, "Under 45 minutes." He said something comparable at a previous employer took a full team and three months of build time. Both figures are Benyo's own account.